**How to poll for updated chats with the Claude API compliance endpoint**

Incremental polling means asking repeatedly for chats that changed since the last position you read. With the List chats endpoint, `GET /v1/compliance/apps/chats`, the supported method has four steps.

1. Leave out `user_ids[]`. Without that filter the query is org-wide, and one request stream covers chats across the whole organization. This approach replaces the deprecated pairing of `user_ids[]` with `updated_at.*` filters and returns the same chats.
2. Set `order_by=updated_at`, so that chats are sorted by last update time.
3. If you want a starting time, use an `updated_at.*` filter. Org-wide queries require the time filter to match the sort key, so a `created_at.*` filter can't accompany `order_by=updated_at`. It belongs with `order_by=created_at`.
4. Move forward with the cursor. Take `last_id` from the most recent response and send it as `after_id`. Store it as an opaque string and don't parse it, because its format may change without notice.

```
GET /v1/compliance/apps/chats?order_by=updated_at&updated_at.gte=2026-01-01T00:00:00Z
GET /v1/compliance/apps/chats?order_by=updated_at&updated_at.gte=2026-01-01T00:00:00Z&after_id=<last_id>
```

A page may contain fewer chats than the limit, or none at all, while the response's `has_more` field is true, so check `has_more` instead of counting items.

Expect to see some chats more than once. A chat comes back in the stream after any of these events:

- It receives a new message.
- It is moved into a project or out of one.
- It is deleted in claude.ai.

Other edits carry no such promise. A renamed chat, for example, is not guaranteed to be returned again.